Opinion articles, newspaper pieces and similar long-form opinion content have their own writing skill in Content Studio, TechWolf's plugin on the Claude plugin marketplace. The listing refers to this kind of text as an opinion piece, adding the terms opiniestuk and op-ed. Requests to write or develop one are handled by `write-opinion`.